**Working with handshake-based MCP servers and clients**

An implementation of Model Context Protocol (MCP) version `2026-07-28`, in which each request states its version and the server accepts or rejects it independently, may need to talk to a server or client built on a handshake-based revision. Those older revisions are `2025-11-25` and all that came before it. The MCP specification addresses interoperability with them under the heading Backward Compatibility.